On her first day as chief of staff at a small software company, Priya asks which workflows she can start on purpose in the Operations plugin from anthropics/knowledge-work-plugins, as opposed to knowledge that Claude applies by itself. The answer is the plugin's six slash commands, each an explicit workflow that the user invokes by typing it.

`/vendor-review` evaluates a vendor, and `/process-doc` documents a business process. `/change-request` creates a change management request, while `/capacity-plan` plans resource capacity. `/status-report` generates a status report for leadership, and `/runbook` creates or updates an operational runbook for recurring tasks.

These differ from the plugin's skills, which are domain knowledge that Claude uses automatically when relevant. All six commands work standalone once Priya provides context and details, and they get "supercharged" with MCP connectors to her team's tools.